**Do I need to declare separate shell and file-editing tools so Claude can write and run scripts in the code execution sandbox?**

One declaration covers both. Adding the code execution tool to a Claude API request automatically makes two sub-tools available to Claude:

- `bash_code_execution` runs shell commands.
- `text_editor_code_execution` views, creates, and edits files, which includes writing code.

The entry in your `tools` list is just this:

```json
{"type": "code_execution_20250825", "name": "code_execution"}
```

To run Python, Claude writes the script with the file sub-tool and executes it with a Bash command. The sub-tool names show up in the response as the `name` of the `server_tool_use` blocks that record what Claude ran.